**Speed for routine work, attention for payments**

Kwame runs an online shop and lets Claude Cowork research suppliers unattended. Now he is considering the same hands-off setup for issuing refunds. The mode he uses, "Automatically approve" (Auto), applies to all of his existing connectors, plugins, the built-in browser, Claude in Chrome, and some Cowork actions like fetching websites. It adds a layer of protection that "Skip all approvals" lacks: actions are reviewed before they happen, except connector tools set to "Always allow." No defense is perfect, though, and no mode replaces his judgment. Refunds involve money, which counts as work with real consequences, along with messages sent as him and important files. For those tasks Kwame should stay close and review what Claude does, or consider switching back to "Manually approve" in the chat box's mode selector.